Back from lunch, a developer at an escape-room booking site reruns the command that worked all morning, `ant beta:organization:service-accounts list`, and gets a 401. Nothing in her setup has changed.

She authenticates to the Admin API with an interactive `org:admin` OAuth token from an `ant` CLI profile named `admin`, exported as `ANTHROPIC_AUTH_TOKEN`. These tokens are short-lived, and the remedy for a 401 is to run the export again:

```bash
export ANTHROPIC_AUTH_TOKEN=$(ant auth print-credentials --profile admin --access-token)
```

Two variables should be unset in that shell. With `ANTHROPIC_BASE_URL` set, a proxy or gateway named there gets the admin token. With `ANTHROPIC_API_KEY` set as well as the token, the SDK and CLI use the API key, which service account endpoints reject. An unattended job such as CI should use a federation rule instead of an interactive login.